A freelance developer named Tomás joins a client project and receives logins for two products he has to work with, Swagger and PactFlow. Before installing anything, he wants to check whether one add-on for Claude reaches both, or whether he needs to look for two.

One plugin covers both. The SmartBear plugin in the Claude marketplace connects Claude to SmartBear tools through the SmartBear MCP server, and its listing names nine of them: BearQ, BugSnag, Collaborator, PactFlow, QMetry, QTM4J, Reflect, Swagger and Zephyr. The listing introduces these names with the word "including".

Tomás finds Swagger and PactFlow among the nine. If the client later gives him access to Collaborator or QMetry, the same plugin names those as well. He adds it with the "Add to Claude" button on the listing.